A consultant planning a large rewrite for a client needs models that can split work among many helpers and check the results, and she wants to keep token spending under control.

Anthropic's code migration article of July 16, 2026 described Claude Fable 5 as its most capable generally available model at that time. It said Fable and Claude Opus 4.8 are particularly good at delegating, directing, and verifying parallel workstreams with subagents, while finding multiple paths towards stated goals. On spending, the article points to how its two featured engineers worked. Jarred Sumner, who ported Bun to Rust, and Mike Krieger, who ported a Python tool to TypeScript, both used Fable for key steps. They did so particularly in an advisory pattern that used multiple model classes to optimize token consumption.